**Need scratch space for the agent that vanishes after each run. Docker. How?**

Use `tmpfs` mounts. They live only in memory and are cleared when the container stops, which suits an ephemeral workspace for a Claude Code or Agent SDK agent that has to write files you don't intend to keep:

```bash
docker run \
  --read-only \
  --tmpfs /tmp:rw,noexec,nosuid,size=100m \
  --tmpfs /workspace:rw,noexec,size=500m \
  agent-image
```

This command runs the container with `--read-only` and gives the agent two writable locations, `/tmp` at `size=100m` and `/workspace` at `size=500m`. Nothing written there survives a stop. If you want to review or retain the output, use an overlay filesystem or a dedicated volume instead.